`build-mcp-app` is the skill in Anthropic's `mcp-server-dev` plugin that gives an MCP server interactive UI widgets. Forms, pickers and confirm dialogs are examples, and they are rendered inline in chat. The skill works on remote servers and also on MCPB bundles, which are local stdio servers packaged with their runtime.